# Worked example: who fills in three Claude Code session variables

Priya runs Claude Code on a machine whose hostname is `devbox`. Three environment variables come up in one afternoon, and each gets its value in a different way.

**A value she chooses.** Remote Control sessions that have no explicit name get an auto-generated one, prefixed by default with the hostname, so hers look like `devbox-graceful-unicorn`. She prefers the project name and adds a line to `~/.zshrc`:

```bash
export CLAUDE_REMOTE_CONTROL_SESSION_NAME_PREFIX="catalog"
```

Had she wanted the prefix for only one launch, the CLI flag `--remote-control-session-name-prefix` would have set the same value for that invocation.

**A value Claude Code assigns.** In a background session, Claude Code sets `CLAUDE_JOB_DIR` to that session's directory, `~/.claude/jobs/<id>`. Her test script inherits the variable when the session runs it:

```bash
./run-tests.sh > "$CLAUDE_JOB_DIR/tmp/results.txt"
cp "$CLAUDE_JOB_DIR/tmp/results.txt" ~/reports/
```

The `tmp` subdirectory is the place for scratch files, and Claude's `Write` and `Edit` calls there raise no permission prompt. The `cp` line matters because the directory is removed when the session is deleted.

**A file that hooks fill.** `CLAUDE_ENV_FILE` holds the path of a shell script whose contents Claude Code runs ahead of each Bash command, in that command's shell process. Priya finds exports in it that she never typed. Four kinds of hook populate the file dynamically: SessionStart, Setup, CwdChanged and FileChanged. She checks those hooks to learn where the exports came from.